A graduate student keeps her lab's bird-survey data in Supabase and wants to test a reorganized table layout apart from the main database. If the experiment works she will bring it in; if it goes wrong she wants to start over or throw it away.

Development branches are what she needs, and the Supabase connector lets Claude manage them through natural language commands. It offers six branch tools:

- `create_branch`
- `list_branches`
- `delete_branch`
- `merge_branch`
- `reset_branch`
- `rebase_branch`

She can ask Claude to create a branch for the new layout, list her branches to check what exists, merge the branch when she is satisfied, reset it to begin again, rebase it, or delete it. She gets these tools by adding the Supabase connector from the Claude marketplace.